While testing a trivia-question generator, a developer ran hundreds of throwaway agent sessions. Weeks later she opens the Claude Console and finds the old conversations still there. She had assumed that finished runs would vanish by themselves.

This is how Claude Managed Agents behaves (beta on the Claude API and Claude Platform on AWS, header `managed-agents-2026-04-01`). A session is a stateful resource, and its transcript, the record of the conversation, persists until you delete it. Clearing out the test runs means deleting them herself.

The retention status of the product matches this design. Managed Agents is not eligible for zero data retention, abbreviated ZDR. One exception exists: self-hosted Managed Agents under Legacy ZDR. Outside that case, a developer should treat Managed Agents as ineligible for ZDR and expect each transcript to remain until it is deleted.